The self-hosted Agent Proxy (public beta) adds a fourth part to a Claude Code self-hosted environment, joining the environment, the runners, and the sessions. It sits between those sessions and the services they call. It can't share a host with a runner: the proxy needs either a machine or a Kubernetes pod of its own in your network, separate from every runner.